**New to this. I filled in `container.skills` on my Messages API call. Is that enough, or is there something else to switch on?**

One more piece is required: the code execution tool. Agent Skills on the Claude API have that tool as a prerequisite, because its container is the place where Skills run. A Skill is a directory holding a `SKILL.md` instruction file and optional scripts and resources, and Claude reaches that content with bash commands in a code execution environment.

Your request therefore needs two things: each Skill's `type` and `skill_id` listed in `container.skills`, and the code execution tool included. The prerequisite holds for the pre-built Skills, such as `pdf` or `docx`, just as it does for custom Skills you upload.